A finding that comes up rarely but has high impact is treated as important for specific segments, while one that comes up often with low impact counts as a quality-of-life improvement. Findings that are both frequent and high in impact go to the top, and those low on both measures are noted and deprioritized. These four quadrants form the priority matrix that the synthesize-research skill, in the product-management plugin of anthropics/knowledge-work-plugins, has Claude create.